**What agents need from a codebase**

Anthropic's article "The path to an AI-native SDLC: where and how to start," about the software development lifecycle (SDLC) and Claude Code, names two things that agents need in order to read and check a codebase. The first is context about the code. The second is deterministic checks, such as tests and lint rules, that show whether the agent's work is correct.

How a team supplies context depends on the type of codebase. For a modern app that the team changes often, the authors recommend asking Claude to read the repo and draft a map. The repo owner corrects that draft and merges it so that later steps can use it. A map should cover four subjects: the main areas of the code, how each area is built and tested, the team's conventions, and the problems that new engineers commonly hit.

Legacy apps and monorepos may need more than a map. For these, the advice is to keep current documentation, both technical and non-technical, in a place that Claude can access, such as a wiki. API documentation, business rules and logic, and descriptions of how key workflows run are the examples given.

The checks also need to be quick. A team should time its test command, and if the run takes more than about two minutes, it should find a faster subset for the area that it plans to change.

The article also takes up whether engineers will ever stop reading code. Its answer is "For some code, probably." The authors observe that few engineers read assembly today and that some source code can go the same way. They set no universal rule, and they leave each organization and team to decide according to its needs.